Managed Agents, whose sessions produce a turn span for each agent turn, has OpenTelemetry support that depends on where Claude is accessed. A span is one step in a trace. The status is "Available", for all models, on the Claude API, on Claude Platform on AWS and on Claude Models on Google Cloud (Anthropic managed). Four other platforms support OpenTelemetry but carry no Managed Agents entry: Amazon Bedrock, Amazon Bedrock (bedrock-runtime), Claude Models on Google Cloud (Google managed) and Microsoft Foundry.